Setup for a Claude Enterprise MCP tunnel can fail when the tunnel holds one valid certificate authority (CA) and one that expired but was never revoked. Both still count, because only revoked CA certificates drop out of the total. In claude.ai, the condition shows as "Limit of 2 certificates reached". The limit involved is the maximum of 2 CAs on a tunnel.